**What to do with `context-1m-2025-08-07` when refusals may be retried**

`context-1m-2025-08-07` has no effect when a Claude model's context window is already 1M tokens. In fallback credit, the beta that lets a refused request be retried on another model with a credit token, the two requests have to send matching betas, and this one isn't exempt. For such models, omit it from the request that might be refused and from the retry alike.